One scope is enough to read both the Activity Feed and organization data on the Claude Compliance API, although those areas have separate scopes of their own (`read:compliance_activities` and `read:compliance_org_data`). A 403 message from the feed shows the shared alternative:

```text
Missing required scopes. Got: ['read:compliance_user_data'] Needed one of: ['read:compliance_activities', 'read:org_audit']
```

The second entry appears in the `Needed one of:` list of every read endpoint. It is the read-only audit scope, `read:org_audit`, and it covers all Compliance API reads.